Hosted on Azure is the Microsoft Foundry hosting option in which an Anthropic-operated service runs Claude inference on Azure infrastructure. It covers eight models: `claude-opus-5-5`, `claude-opus-5`, `claude-opus-4-8`, `claude-sonnet-5-6`, `claude-sonnet-5-5`, `claude-sonnet-5`, `claude-haiku-5-5` and `claude-haiku-4-5`. All eight also come in a Hosted on Anthropic version. The overlap runs one way only, since the remaining Claude models on Foundry have no Azure-hosted version.